Two comedians record a weekly ninety-minute conversation on video, and neither has the patience to rewatch it looking for the bits worth posting as short phone-shaped videos.

In the VideoDB plugin from the Claude marketplace, the vertical-shorts-and-reels skill is meant for this job. It turns a long video into vertical Shorts, Reels or TikToks, and it picks the moments on the user's behalf. Its description says to use it when someone wants the best parts, highlights, funniest moments or strongest hooks found in the recording.

The choosing is what sets this skill apart. The comedians do not need to supply timestamps or describe each joke in advance. They can ask for the funniest moments of the episode, and the skill selects those moments and makes them into vertical videos.